`javascript_exec` is a member tool of the browser use client toolset in the Claude Messages API. Naming it as a key in the entry's `configs` object with `enabled` set to `true` switches it on:

```json
{
  "type": "browser_toolset_20260801",
  "configs": {
    "javascript_exec": { "enabled": true }
  },
  "cache_control": { "type": "ephemeral" }
}
```

Notice that `cache_control`, the prompt-cache breakpoint, sits beside `type`. It goes on the toolset entry only and never inside a member's settings.